An evening-class instructor collects poems on a Padlet board and has set a Friday deadline. He will be away when it passes, and he wants the board to close for the round at that time. Occasionally he also needs to reopen it for a student with an extension.

The Padlet connector for Claude has two features that fit. It can schedule automations, and a timed freeze is one example, so the Friday cutoff can be arranged in advance. It can also freeze or unfreeze boards on demand, which suits the extension: unfreeze for the late poem, then freeze again.

Its tool list includes `create_automation` and `freeze_padlet`. Deleting an automation is irreversible, so that operation is annotated as destructive and the assistant confirms with the user first.